OpenAI's `reasoning_effort` field has no influence on Claude, because the OpenAI SDK compatibility layer for the Claude API ignores it. Thinking is governed by the model and the `thinking` field instead. Claude 5 and later models and Claude Mythos Preview think by default. Other models think when `thinking` is set to `{"type": "enabled", "budget_tokens": N}`. Sending `{"type": "adaptive"}` as the `thinking` value returns a 400 error.